# How to hand a Claude Mythos 5.2 project to a client's account

An agency built an agent on Claude Mythos 5.2 through the Claude API and is passing it, with saved conversations, to a client that has its own account.

**1. Confirm the client's access.** Claude Mythos 5.2 is available only to organizations verified through Anthropic's verification programs, such as the Cyber Verification Program. The client requests access by applying to the program that covers its use case or by contacting its account team.

**2. State the retention terms.** Claude Mythos 5.2 and Claude Fable 5.2 are Covered Models that require 30-day data retention. Legacy zero data retention (Legacy ZDR) excludes them unless Anthropic expressly authorizes otherwise.

**3. Expect saved reasoning to stay behind.** Thinking blocks from either model function only in the account that produced them or in a linked account. If the client's account is not linked, replayed requests succeed, but the API strips those blocks before they reach the model.

**4. Measure the drops.** Send the `thinking-binding-controls-2026-08-01` beta header, which reports them on the Claude API and on Claude Models on Google Cloud (Google managed). This Python function counts the entries in a response body already parsed from JSON:

```python
def cross_account_drops(body):
    return sum(
        1
        for item in body.get("input_transformations", [])
        if item.get("reason") == "organization_binding_mismatch"
    )
```

Each matching entry stands for one block that was dropped because another account produced it.